**I have two outputs from different runs and want them judged side by side in a blind test. Does skill-creator have guidance for that?**

It does. The file is `agents/comparator.md`, part of the skill-creator skill in Anthropic's claude-plugins-official GitHub repository, and it describes how to do a blind A/B comparison between two outputs. Like the other files in the `agents/` directory, it contains instructions for a specialized subagent, and Claude is told to read it when it needs to spawn that subagent.

One condition applies. Skill-creator's SKILL.md says that blind comparison requires subagents and that Claude.ai doesn't have them, so its instruction for Claude.ai is to skip the blind comparison.